Status `400` combined with the error type `invalid_request_error` is the Claude API's response to two problems with the `anthropic-beta` header, the request header that turns on experimental features. In the first, the header holds a beta name that is invalid. In the second, the name refers to a beta that the caller's organization has not been given access to. Either problem stops the request. The rule applies equally when a client SDK builds the header from a list of beta names, as the Python SDK does with its `betas` parameter.